**Code review: one checkpoint variable for every child organization**

The Python draft below verifies Access Transparency transparency logs for a parent organization. A transparency log is the append-only, signed record of Access Transparency events that Anthropic keeps for an organization and serves through the Compliance API. It is in beta, so endpoints and response shapes can change. A checkpoint is the signed statement that commits to every entry so far. The helper functions are the team's own.

```python
saved = load_checkpoint("checkpoint.txt")
for child in children:
    latest = fetch_checkpoint(parent_key, organization_id=child)
    check_consistency(saved, latest)
    saved = latest
store_checkpoint("checkpoint.txt", saved)
```

**Keep: the single key.** A parent-organization key can read the log of any enrolled child organization when the request carries `organization_id`, so the job needs no per-child credentials.

**Fix: the shared `saved` value.** The children do not share a log. Each one has a separate log, a separate origin (the fixed string `axt.anthropic.com/<organization UUID>`), and a separate saved checkpoint. This loop asks whether one child's checkpoint extends a different child's checkpoint, and those describe unrelated trees. Verify every child independently and store its state apart from the others:

```python
for child in children:
    path = f"checkpoints/{child}.txt"
    saved = load_checkpoint(path)
    latest = fetch_checkpoint(parent_key, organization_id=child)
    check_consistency(saved, latest)
    store_checkpoint(path, latest)
```

**Check: `check_consistency`.** A consistency proof shows that the current log still extends an earlier checkpoint. The log's consistency proof, inclusion proof, and Merkle tree algorithms are the ones defined in RFC 9162, so review this helper against that specification.

**Handle: `404`.** A log is created when the first Access Transparency event is recorded for an organization after enablement. Until then, every transparency log endpoint returns `404` for it.